**Seeing what an invitee was offered**

*Hi! Someone on my team invited a contractor to our organization last week, and I'd like to know which role and groups came with it. Does the Claude Compliance API keep that?*

Look for the `org_user_invite_sent` activity in the feed at `GET /v1/compliance/activities`. It is recorded when an organization user invite is sent. `invited_email` holds the address the invite went to, `invited_role` is the role the person will get on joining, and `invited_rbac_group_ids` is an array of IDs for the RBAC groups they will be added to when they join. There is also an `invited_seat_tier` field. All four are optional and can be null, so your code should cope with any of them being missing.